A customer locked in for the full term, unable to cancel merely because it has stopped using the service, is facing what a contract review calls "No termination for convenience." When the most it can recover after the vendor breaks something is a year's worth of what it paid, the review's phrase is "Liability capped at 12 months fees." These pairings of plain meaning and legal finding appear in the translation table of `stakeholder-summary`, the commercial-legal plugin skill in Anthropic's claude-for-legal repository that rewrites reviews for business stakeholders.